Five npm workspaces make up the Canopy project management app inside `generated-app/`, and the root `package.json` lists them:

```json
{ "workspaces": ["shared", "backend", "frontend", "infrastructure", "e2e"] }
```

Each one gets a scaffolded directory and package file, and a strict `tsconfig.base.json` is created alongside them. Running `npm install` then confirms that references between workspaces resolve. These four steps are Phase 0, Monorepo Setup, of `prompts/canopy/BUILD_PLAN.md`, the Canopy build plan from Anthropic's archived AWS re:Invent 2025 demo repository, which makes the monorepo layout mandatory.